Supplier price lists reach a construction estimating app as large spreadsheets. So far the developer has converted each one to text and pasted it into the agent's instructions, which is clumsy and leaves the agent with no actual file to work on.

Claude Managed Agents, a beta API that requires the `managed-agents-2026-04-01` header, lets him upload files and mount them in the sandbox, where the agent reads and processes them. He uploads the price list, mounts it, and asks for a bid based on it. Results travel back as files too. The agent writes output to `/mnt/session/outputs/`, and he lists it through the Files API with the session ID as `scope_id`. A file can appear a few seconds after the session goes idle, so he lists again if it is missing. In the Python SDK:

```python
files = client.beta.files.list(scope_id=session.id, betas=["managed-agents-2026-04-01"])
if files.data:
    content = client.files.download(files.data[0].id)
    content.write_to_file("/tmp/output.txt")
```